**Is Cowork still a separate thing from regular Claude chat, or did Anthropic merge them?**

Anthropic merged them. In an entry in its Claude changelog titled "Claude Cowork and chat are now one Claude," Anthropic announced that everything Cowork does is available from any conversation. Anthropic described the change as a rollout starting on Pro, Max, and Ultra plans, with other plans coming afterward. Once it has reached your account, Cowork's abilities, including larger jobs such as producing a report or a presentation, are open to you in an ordinary Claude chat.